**The MCP group rules keep mentioning "Core Maintainers" and "Members". Where are those roles defined, and does joining a group help me get one?**

They come from SEP-2148, the MCP Contributor Ladder. That Specification Enhancement Proposal defines the org-wide contributor roles of the Model Context Protocol: Member, Maintainer, Core Maintainer and Lead Maintainer. SEP-2149, the group governance and charter proposal (created 2025-01-15, Final), is its companion and refers to those roles throughout. On your second question, yes: SEP-2149 names participation in a Working Group or Interest Group as a recognized pathway to advancing on the ladder. Because SEP-2149 is Final, it stands as a record of the accepted design and omits changes made afterwards.